# Briefing: What Claude's Eval Audit Report Should Look Like

The eval-audit-and-sweep skill, in the "Picking the Right Model" folder of Anthropic's cwc-workshops repository, has Claude audit an LLM evaluation suite before sweeping it across models and inference parameters. Its `audit.md` file also instructs Claude on writing up the results.

**Tone.** Findings are to be observations and suggestions, using phrasing like "you might consider…" in place of "you must change this." Each one states what Claude saw, why it might matter and one concrete change, and the user then decides. The stated reason is that the eval's builder almost always has context Claude lacks, such as a constraint, a deadline or a deliberate tradeoff.

**Order.** The report opens with problems likely to make numbers actively misleading: infra errors scored as model failures, "no answer" conflated with "negative answer," ground truth the agent can reach, a non-deterministic judge, and retries folded into latency. Issues that add noise or limit generality without flipping conclusions come second, such as a smallish dataset, a missing human baseline, or a saturated item or two.

**Content.** Claude is told to cite the actual file, function, task ID or transcript line, to say plainly when part of the eval is fine, to report only the handful of findings that matter most, and to offer to make small code fixes.

**Standing suggestions.** Two practices are worth proposing whatever the audit finds. One is maintaining the eval as a living suite: production failure modes become new cases, saturated items are retired or hardened, and a drifting grader is re-calibrated. The other is asking a strong model to read the tasks, rubric and a handful of graded transcripts and say where a reasonable person might dispute a label. The per-task version yields a shortlist for human review and does not replace that review.